Claude Code, Anthropic's coding product, is presented as able to run multi-hour refactors and migrations. Anthropic says it is designed to follow imports across the repository, run the user's tests and keep going when something breaks. The user remains involved in these long jobs, since Claude Code is also designed to check in when it needs a decision.